Before writing any agent logic, a genealogy startup's engineer drafts a list of helpers to build: something to open files, something to save them, a text searcher, a shell runner and a page downloader. The estimate comes to two weeks.

Claude Managed Agents already supplies these in its prebuilt toolset, `agent_toolset_20260401`, which contains eight built-in tools:

- `bash` for shell commands
- `read`, `write` and `edit` for opening, creating and changing files
- `glob` for matching file names and `grep` for searching text
- `web_fetch` for fetching a URL and `web_search` for searching the web

In a `cloud` environment Anthropic runs them on the session's container. In a `self_hosted` environment the engineer's own worker supplies and runs the file and bash tools, while the two web tools run on Anthropic's servers either way. The recommended start has `web_fetch` and `web_search` disabled until the job needs them.